**A conversation about a refund agent**

Two engineers discussed an agent on `claude-opus-5-6` that audits an order and then issues a refund through the Claude Messages API. The audit takes several minutes, so they planned to use async tools, which let the application reply to a slow call with a running result (`status: "running"`) and deliver the outcome later.

"The audit is a shell command that Claude runs with the bash tool," said Priya. "Can I mark that result as running?"

"No," said Tomas. "Bash is an Anthropic-schema client tool, and calls to those can't be async. Define a custom tool, say `audit_order`, and run the command behind it."

"Then Claude waits for the audit before it calls `issue_refund`?"

"Don't count on that. `claude-opus-5-6` keeps working while a call runs, so it can call the refund tool before the audit has passed. A payment is a risky step, the same as a deploy. Our code has to refuse the refund until we know that the audit passed. Claude's reading of a tool result can't be the safeguard. We should settle how we handle tool output safely before we build any of this."

Priya opened the existing loop. "It stops on `end_turn`. That seems harmless."

"It isn't, once a call can stay open. Claude might tell the customer that the audit has started and end its turn. That's normal, and the work isn't over. A loop that exits on `end_turn`, or one that runs `while stop_reason == "tool_use"`, quits with the audit still running. Ours has to wait for the audit and send the result in a new `user` message."